**Q: My Claude tool has an open schema with no named fields. What should the prompt say so the keys and values come out sensibly?**

Explain the key-value convention and give examples. The Claude Cookbook's recipe on extracting structured JSON with tool use (April 3, 2024; Anthropic Python SDK, `claude-haiku-5-5`) does this for `print_all_characteristics`, a tool whose schema is `{"type": "object", "additionalProperties": True}`. Its prompt includes this line:

```text
The print_all_characteristics tool takes an arbitrary number of inputs where the key is the characteristic name and the value is the characteristic value (age: 28 or eye_color: green).
```

That sentence tells Claude that any number of inputs is allowed and what keys and values should hold, with `age: 28` and `eye_color: green` as sample pairs.